Nobody on the team behind a pet-sitting scheduler on Claude Fable 5.1 edits history on purpose. Yet messages pass through the app's own `ChatEntry` class on their way to storage and return slightly altered. Separately, "keep replies short" is attached to each new user turn and removed from it on the next request.

Both habits break preserved thinking, under which a replayed `thinking` block must match the conversation sent before it.

Drift from a round trip through an SDK or the app's domain model is Tier 1, accidental. The product gains nothing from it, so remove the edit and resend earlier messages unchanged.

The reminder is Tier 2, fixable. It serves a purpose, but injecting and then stripping it rewrites an earlier turn. Handle it with the append-only recipe, so that nothing already sent changes. Each fix is applied once.